`compaction_control`, the client-side compaction parameter for Claude API tool runners, is not supported by the tool runners in the Python SDK (v1.0 and later) or in the C#, Go, Java and PHP SDKs. Each of these SDKs has a tool runner, but none summarizes the history on the client through this parameter. The replacement is server-side compaction at a token threshold. It works together with the tool runner when the `compact_20260112` edit is passed in the request's `context_management` parameter.